# Briefing: Best Practices for Slash-Command Workflows

A slash-command workflow is a multi-step process built from one or more Claude Code slash commands. The advanced-workflows.md reference in the plugin-dev plugin's command-development skill (anthropics/claude-plugins-official) groups its recommendations for such workflows under four headings, with 19 practices in total.

**Workflow design (five practices)**
- Clear progression: number the steps and show the current position.
- Explicit state: do not rely on implicit state.
- User control: provide decision points.
- Error recovery: handle failures gracefully.
- Progress indication: show what is done and what is pending.

**Command composition (four practices)**
- Single responsibility: each command does one thing well.
- Composable design: commands work together easily.
- Standard interfaces: input and output formats stay consistent.
- Loose coupling: no command depends on another command's internals.

**State management (five practices)**
- Persistent state: keep it in `.local.md` files.
- Atomic updates: write complete state files atomically.
- State validation: check the state file's format and completeness.
- Cleanup: remove stale state files.
- Documentation: document the state file formats.

**Error handling (five practices)**
- Fail fast: detect errors early.
- Clear messages: explain what went wrong.
- Recovery options: provide clear next steps.
- State preservation: keep state for recovery.
- Rollback capability: support undoing changes.

State appears in three of the four lists. The design list asks for it to be explicit, the state management list says where to store it and how to maintain it, and the error handling list asks for it to be kept so that recovery is possible.